# Decision guide: `first_match` or `layered` for Claude apps gateway policies

The `managed` block of a Claude apps gateway's `gateway.yaml` maps identity provider groups to settings. Its policy mode decides what a user in several groups receives.

**Keep the default, `first_match`,** when one role policy describes each person. The user gets the first matching policy on top of the `match: {}` catch-all.

**Set `policy_mode: layered` beside `policies`** when groups represent separate grants or restrictions. All matching policies apply, down to the first `match: {}`. Every gateway replica must run Claude Code v2.1.316 or later.

Consider three policies in this order: `no-web` denies `WebFetch`, `opus-users` sets `availableModels: [opus, sonnet]`, and `match: {}` sets `availableModels: [sonnet]` with `enforceAvailableModels: true`. Someone in both groups is limited to `sonnet` under `first_match` and gets `opus` and `sonnet` under `layered`. Either way, `WebFetch` is denied and `enforceAvailableModels` is `true`.

Check these points before switching to `layered`:

- **Combinations can loosen rules.** Suppose `match: {}` sets `sandbox.enabled: true`, one group has `permissions.allow: ["Bash"]`, and another has `sandbox.enabled: false`. A member of both runs `Bash` with the sandbox off. List the `Bash` policy first and give it a copy of the catch-all's whole `sandbox` block.
- **Order settles name clashes.** `env`, `modelOverrides` and `skillOverrides` merge by name, and the earliest matching policy that sets a name provides the value. `desktop` keys, apart from `managedMcpServers`, use the base `desktop` block's rules.
- **MCP servers accumulate from gateway v2.1.321.** `managedMcpServers` entries add up by name, so upgrading can give users extra servers plus the credentials in their `headers`. To stop a policy's `cli` or `code` block from taking servers from lower policies, set `managedMcpServers: {}` there.